The cloud browser in Claude keeps a user's sign-in after the user hands control back. When a user signs in to a site there, Claude stays signed in to that site in that chat or task and can act as the user. Signing out before handing the browser back prevents this. The cloud browser runs on Anthropic's servers and is in beta, rolling out gradually on Pro, Max, and Ultra plans.